**Q: I figured Fable 5.2, Opus 5.6, Sonnet 5.6 and Haiku 5.5 differ only in price and speed. Is anything else different when I swap between them?**

A: Three more things change between these Claude models.

**Default effort on the Claude API.** Claude Fable 5.2 defaults to `high`, while Claude Opus 5.6, Claude Sonnet 5.6, and Claude Haiku 5.5 default to `medium`.

**Reliable knowledge cutoff.** Opus 5.6 and Sonnet 5.6 reach October 2026. Fable 5.2 and Haiku 5.5 stop at June 2026.

**Thinking.** All four offer adaptive thinking, where the model decides how much to think and the effort parameter steers it. It is always on for Fable 5.2, Opus 5.6, and Sonnet 5.6. Haiku 5.5 supports adaptive thinking but isn't marked as always on.